**Downloads on iOS 14.5 and later with Zoom Virtual Agent**

Download behavior on iOS 14.5+ is something that a Zoom Virtual Agent iOS integration should handle wherever it is needed. The requirement stands next to two others: registering scripts and handlers before web interaction, and keeping the deprecated `openURL` command as a fallback only. Together they form the hard guardrails of `virtual-agent/ios`, a skill in the partner-built Zoom plugin for Claude in Anthropic's knowledge-work-plugins GitHub repository.